**Q: We keep our books in Zoho Books rather than QuickBooks. My understanding is that the business pulse treats it just the same. Correct?**

That's right. The business-pulse skill in Anthropic's Small Business plugin names five ledgers: MYOB, NetSuite, QuickBooks, Xero, and Zoho Books. It treats them as peers, and none takes precedence over another. Whichever one is connected becomes the system of record for cash, revenue, and AR (accounts receivable), which means the pulse reports the number that the owner's bookkeeper or controller sees. Moving from one ledger to another leaves the metrics and the report sections the same. Only the tool names change.